**Linked billing: the app owner's settings govern the request**

Linked billing (beta, part of Claude Platform OAuth) changes who pays for a Claude API request, while the request itself still runs in the app owner's organization. If you own the app, these settings of yours apply to requests that you bill to a customer:

* Rate limits
* Usage tier
* Model access
* Service tier
* Data retention
* Encryption keys